A Claude Code gateway routes model API requests, and some other Claude Code traffic does not use it. Version checks and downloads go from Claude Code directly to Anthropic, separate from the gateway path. An organization that deploys a gateway therefore still has to give its network egress to the domains that Claude Code requires.